Agency users of Claude Desktop authenticate to Claude for Government in their default browser, with a pairing code linking the browser to the app. The app shows the code after asking the Claude for Government host to begin a sign-in. In the browser, the host's page collects the agency email address and forwards the user through the sign-in service to the agency's identity provider. The final steps are acknowledging the system-use notification, confirming that both codes are the same, and approving. The whole sequence begins when the user picks **Sign in with your organization**.